`checked` on an option in a `doc-ask` block, the decision form of the html-plan plugin in Anthropic's claude-plugins-community repository, is the plan author's recommendation. The option gets a "suggested" tag, and "I changed nothing" is then a full answer from the reader. The skill says never to leave a radio group without one.

```html
<label><input type="radio" name="retry" value="3" checked> Yes, 3 times, 5 minutes apart</label>
<label><input type="radio" name="retry" value="no"> No <small>the user presses “Try again”</small></label>
```

In this group, retrying 3 times is the recommended choice.